# How to make Claude Desktop refuse unknown SSH host keys

These steps are for administrators whose users open SSH remote sessions in Claude Desktop through the device's OpenSSH client. They don't cover the app's built-in SSH client. With the OpenSSH client, OpenSSH's own host key checking decides whether a host is trusted, so each host's key should be on record before anyone connects.

**What happens without these steps.** When a host presents a key that isn't on record and Claude Desktop can show a prompt, the user sees the key's fingerprint and is asked whether to trust it. No question appears if the user's own SSH configuration accepts new keys without asking. A key that the user trusts is saved to that user's `known_hosts` file.

**Step 1: Put the keys on record.** Distribute the host keys in the client's system-wide `known_hosts` file, such as `/etc/ssh/ssh_known_hosts`. Distributing a host certificate authority is the alternative.

**Step 2: Turn on strict checking.** Add the setting to the client's system-wide configuration file, such as `/etc/ssh/ssh_config`:

```
Host *
    StrictHostKeyChecking yes
```

**The result.** Where the setting applies, `ssh` refuses any host whose key it can't verify. Claude Desktop shows a "Couldn't connect to" message, and **View details** reveals "SSH host key verification failed".

**Limits to plan for:**

- The system-wide file governs other uses of the same client too, such as `git` over SSH.
- A user can override the setting.
- `ssh` accepts a key that the user adds to their own `known_hosts` file.